Users of a genealogy research app ask it to trace a family line, and Claude then searches parish records, census indexes and ship manifests for several minutes. Many people close the tab because nothing on screen changes. Progress updates on Claude Platform address this. On supported models such as `claude-opus-5-5`, Claude writes short notes between tool calls that say what it found and what it does next, for example that a baptism record turned up and the 1881 census is next. These notes are meant for the person watching the agent, and they aren't Claude's reasoning. The app can show each one as a status line. To receive their text on the Messages API, set `thinking.display` to `"updates"` and send the `thinking-display-updates-2026-08-18` beta with each request, since the display setting is in beta.